**Structured, documented and lean tool responses**

A customer lookup that returns `[{"customer_id": "C1", "revenue": 45000}]` is easy for a script to process: the format is machine-readable and holds nothing extra. It becomes more useful still when the tool's description spells out the JSON structure and says that `customer_id` is a string and `revenue` a number. These qualities matter because the reader of the result is code that must deserialize it, and surplus data adds processing overhead. They are the tool design practices for programmatic tool calling, the Claude API feature where Claude calls tools from the code execution container (`code_execution_20260120` or later).